Suppose a background run of many agents in Claude Managed Agents turns out too expensive, too slow or weaker in quality than wanted. Before changing anything, read the workflow behind that run. Its author is the agent, so reading it shows what the agent set up. This order of work, reading first and adjusting second, applies to tuning the feature called dynamic workflows.